Tomás, a backend developer at a logistics firm, has two search classes for his document assistant and expects to write separate glue code for each one.

In the multi-index RAG pipeline from the Claude Academy course on Claude with Google Cloud's Vertex AI, that glue stays small. The `VectorIndex` class (semantic search with embeddings) and the `BM25Index` class (lexical keyword search) share nearly identical APIs. Each has `add_document()`, which adds a text chunk, and `search()`, which returns chunks and scores. Since the methods work the same way, a single Python `Retriever` class can wrap both and treat them alike:

```python
def add_document(self, document):
    for index in self._indexes:
        index.add_document(document)
```

Tomás adds each chunk once through the `Retriever`, and the loop passes it to every index without needing to know which kind it is.